**Five patterns to flag when auditing a Claude Managed Agents event loop (beta)**

These checks apply to any client whose agent can start dynamic workflow runs, the jobs that spread many pieces of work over server-created threads.

**Pattern 1: breaking on every `session.status_idle`.** While a run is running, the session stays `running`, apart from a `requires_action` idle when no thread is working and one waits on the client. A paused run gives no such protection, so this break can exit with paused runs open and work unfinished.

**Pattern 2: breaking on `workflow_run.status_ended`.** The agent still has a turn to take on the run's ending notice, which the server sends it once the run is over, and it may launch another run there. Recheck the open runs afterwards. Only runs ended by archiving or terminating the session skip the notice and the turn; `session.status_terminated` follows those.

**Pattern 3: no branch for `evaluated_permission` of `ask`.** An `agent.tool_use`, `agent.mcp_tool_use` or `agent.custom_tool_use` with that value is paused for confirmation. This occurs under `always_ask`, or under `auto` when no determination was made. Only the client's answer releases the call, so without a branch it hangs indefinitely.

**Pattern 4: an `ask` branch that approves unconditionally.** It fixes the hang by removing the safeguard, making `always_ask` behave as always allow. With nobody present to decide, the right answer is to deny.

**Pattern 5: sending a custom tool result with no error handling.** The server can refuse the answer with a 400. The loop should log the refusal and keep reading events, since stopping would abandon runs it is still tracking.